An in-place upgrade to the Claude Team plan, which converts the user's existing organization into the Team organization, changes project visibility. Once the upgrade is complete, projects in the account that were public become private. To let others in the organization see a project, its owner grants them access from that project's Share menu.